Three outcomes can come from one toolset: a tool that is on and undeferred, a tool that is on with its description initially withheld from the model, and all others off. For a Model Context Protocol (MCP) calendar server behind the MCP connector, a Claude Messages API beta, it looks like this:

```json
{
  "type": "mcp_toolset",
  "mcp_server_name": "google-calendar-mcp",
  "default_config": {"enabled": false, "defer_loading": true},
  "configs": {
    "search_events": {"enabled": true, "defer_loading": false},
    "list_events": {"enabled": true}
  }
}
```

Both defaults are overridden for `search_events`, whereas `list_events` overrides only `enabled` and so keeps `defer_loading: true`. This is the mixed pattern, an allowlist with per-tool configuration.